A meeting-notes bot keeps a separate request builder for each Claude model it can call. One builder omits `thinking` blocks, and another removes the beta header and the `block_binding` field in case the next model objects.

Neither precaution is needed on the Claude API. When a conversation switches models, send the same `messages`, thinking blocks included, to every model. The API leaves out blocks that the current model cannot read. There is one exception: a model that doesn't accept `role: "system"` messages, such as Claude Sonnet 5, gets requests with those messages omitted.

Leave the beta header and `block_binding` in place across the switch too. The `block_binding` object is accepted wherever the request's `thinking` type allows it. On every model that runs the check on replayed thinking blocks, that type is `adaptive`.